An online furniture store needs descriptions for 40,000 products before a spring relaunch. Nobody is waiting on any single description, yet the developer's script sends them one by one at full price, and the estimate looks too high.

The Message Batches API on the Claude API suits this job. It processes many Messages requests asynchronously, and all usage is charged at 50 percent of the standard API prices. The discount covers both sides of the bill: the input tokens sent and the output tokens generated. Most batches finish in less than 1 hour.

Batch prices are quoted per MTok, which stands for million tokens. A price of $5 / MTok means $5 for every million tokens. To budget the relaunch, the developer estimates input and output tokens in millions and multiplies each by the chosen model's batch rate.